An operations analyst, Hana, builds a timeline of what happened to her company's deployments. She has been stamping each incoming Claude API notification with her server's clock, but messages wait in her internal queue first, so the timeline shows when they were processed.

The time she wants is already in the payload. With the Claude API's beta webhooks, each payload is a `BetaWebhookEvent`, and its top-level `created_at` field records when the event occurred. The value is a string, not a number, and it holds an RFC 3339 timestamp (format `date-time`). Hana stores `created_at` in her timeline table and parses it as RFC 3339. A payload has this shape, with placeholder IDs and the deprecated `data.id` omitted:

```json
{
  "type": "event",
  "id": "<event ID>",
  "created_at": "2026-03-14T09:26:53Z",
  "data": {
    "type": "deployment.paused",
    "deployment_id": "<deployment ID>",
    "organization_id": "<organization ID>",
    "workspace_id": "<workspace ID>"
  }
}
```